A data engineer named Tomasz wants his Claude Code sessions capped at 200K of context, even on models that can hold a million. He wonders whether the cap still applies after he switches to a Claude model that arrived later than his setup.

The variable he relies on is `CLAUDE_CODE_DISABLE_1M_CONTEXT`. Claude Code 2.1.223 changed it to hold every Claude model with a native 1M window to 200K. Previously it applied only to a fixed list of models. The limit is enforced through auto-compaction, in which Claude Code compacts the conversation automatically as it grows.

Because the cap depends on auto-compaction, the same release added a check that Tomasz can watch for: a startup warning appears when auto-compaction isn't holding the session to 200K.